Claude for Financial Services is installed in Claude Code by first adding its marketplace and then installing `financial-analysis`, which carries the core skills and connectors and goes in before other plugins. Named agents and vertical skill bundles follow, each with the same `@claude-for-financial-services` suffix.

```bash
claude plugin marketplace add anthropics/financial-services
claude plugin install financial-analysis@claude-for-financial-services
claude plugin install pitch-agent@claude-for-financial-services
claude plugin install investment-banking@claude-for-financial-services
```

Other agents include `gl-reconciler` and `market-researcher`, and another vertical bundle is `equity-research`.